Fast mode trades cost for speed. Used with Claude Mythos 5.2, it makes the model's output arrive faster, and it is charged at premium pricing. The feature applies to Messages API requests. For context, Mythos 5.2 has a comparative latency rating of Moderate and base prices of $8 input and $40 output per million tokens, and the model is open only to organizations verified through Anthropic's verification programs.